A developer maintaining an internal admin dashboard for a logistics company keeps a hand-typed list of Claude model names in a dropdown. The list goes stale, and someone has to edit it by hand each time. The Models API on Claude Platform removes that chore, because it lists the available models directly.

In the Anthropic C# SDK, `client.Models.List()` returns a page of results. Calling `Paginate()` on that page produces a sequence that `await foreach` walks through to reach every result, and each item exposes its identifier as `ID`. Here `client` is an `AnthropicClient`:

```csharp
var page = await client.Models.List();
await foreach (var m in page.Paginate())
{
    Console.WriteLine(m.ID);
}
```

The dashboard can add each `m.ID` to its dropdown in place of the `Console.WriteLine` call.